**I heard outreach-composer has a word cap on the opening email. Is that true, and why would it keep things so short?**

It is true. The outreach-composer skill in Anthropic's Small Business plugin has a length rule that keeps the first message of a sequence under 120 words. The stated cap applies to that opening message. The skill's reason concerns the recipient: small business owners in this segment sell to people who read on their phone between jobs. The rule appears in Step 3 of the skill, the step in which Claude writes the sequence of outreach and follow-up messages.